The basic `while let Some(event) = stream.try_next().await?` loop for Claude Managed Agents (beta) in the Rust SDK answers a single tool call before it reads anything else. Every arm of its `match` awaits its work inline, so a slow custom tool or a slow approval leaves later events unread until that arm finishes.

```rust
while let Some(event) = stream.try_next().await? {
    match event {
        Event::AgentToolUse(call) if call.evaluated_permission == Some(Permission::Ask) => {
            confirm(&call.id, approve(&call.name, &call.input)).await?; // reading waits here
        }
        _ => {}
    }
}
```

In this loop, `approve` is your own decision function and `confirm` sends the decision to the session. Moving slow work into `tokio::spawn` keeps the loop reading.